Representing the seller in a company sale, an M&A partner is setting up a workspace for the deal and must classify it. The intake of the `matter-workspace` skill, in the corporate-legal plugin of Anthropic's claude-for-legal repository, asks two classification questions. For matter type, Claude is told to read the plugin's practice profile for typical categories; for corporate-legal these are M&A buy-side, M&A sell-side, financing, board matter, entity reorg, integration project and other. His deal fits M&A sell-side. For confidentiality level, the choices are standard, heightened and clean-team. The skill notes that heightened prompts extra care in cross-matter settings. Both questions come up when he runs `/corporate-legal:matter-workspace new <slug>`, and his answers go into the matter's `matter.md` file.